**Catching a mistake before it is written**

Responses from Claude models, including Claude Opus 5.6, are generated token by token, where each token is a word or a piece of one. If generation starts directly on the answer, there is no earlier moment in which to try an idea or spot an error. Claude Platform provides that earlier moment: a phase for putting the problem in Claude's own terms, trying approaches, verifying results and discarding the ones that fail. The feature that supplies this phase is thinking.